A study coordinator has a long drafting job running and a meeting coming up. She would like to see how many stages are finished and know where that status is recorded.

The clinical-trial-protocol-skill, in the anthropics/life-sciences repository, tracks progress in a file and on screen. It tells Claude to update `waypoints/intervention_metadata.json` after each step. It also tells Claude to show progress indicators to the user and give clear feedback on what is happening. The skill's examples are "Progress: 3/6 steps complete" and "Progress: 2/2 research steps complete". The six-step count matches Full Protocol Mode, which runs Steps 0-5, and the two-step count matches Research Only Mode, which runs Steps 0-1. The coordinator can read the indicator during the run or check the metadata file for the recorded status.